**Spelling of the unthreaded setting in Go, C#, Java and others**

*Polyglot shop. We want the SDK thread helper to drop `thread` when Claude's API can't store a conversation. Exact names per language?*

For message threads (Claude API, beta), set this when you create the helper:

| Language | Setting | Value |
| --- | --- | --- |
| Go | `UnsupportedRequestBehavior` | `BetaMessageThreadUnsupportedRequestBehaviorContinueUnthreaded` |
| C# | `UnsupportedRequestBehavior` | `ContinueUnthreaded` |
| Java | `unsupportedRequestBehavior` | `CONTINUE_UNTHREADED` |
| TypeScript, PHP | `unsupportedRequestBehavior` | `continue_unthreaded` |
| Ruby | `unsupported_request_behavior` | `:continue_unthreaded` |

It matters when a continue request still returns 404 right after the full conversation was replayed in a new create request, which can happen with a very large conversation. With the setting, the helper sends the conversation without `thread`. Otherwise it replays on every turn.